**Q: Our startup check treats the init message's `tools` array as the complete list of MCP tools for every configured server. Occasionally a server's tools are missing. Is the Claude Agent SDK dropping them?**

The array isn't guaranteed to cover every configured server. Claude Code emits the init message after the first-turn connection wait for servers passed in `options.mcpServers`. Its `tools` array then holds the `mcp__` tools from two groups: servers that have connected by that point, and servers with a cached tool list. Tools of any other server that hasn't connected are absent.

Check the server's status in the same message before concluding anything. A server still connecting when the first turn starts shows `pending` and continues in the background, and Claude can use its tools once it connects.